**Coordinating when Slack is unavailable**

If Slack goes down, a team using Anthropic's On-Call Kit needs somewhere else to work, and Claude cannot help in that situation. The kit therefore asks humans to settle a meeting place in advance, so the decision isn't made in the middle of the outage. A video-call bridge combined with the pager's incident notes is the suggested example. The team writes and owns this note, which appears in ONCALL.md as the out-of-band path.